The translation kickoff prompt in the Claude Code Migration Kit requires Claude to set the model explicitly on every agent call. Implementers, the agents that translate files, run on `[implementer model]`, and reviewers run on `[reviewer model]`; both placeholders are filled from the Model plan signed off at the feasibility gate. Fixers use `[implementer model]` unless the Model plan says otherwise. Letting an agent inherit the session default model is a deviation, and Claude has to log it.